**Three properties that matter for label transfer**

Handling batch effects between reference and query, transferring labels probabilistically, and placing both datasets together in one shared embedding space are three properties that make a model good at label transfer, the prediction of cell types in new query data from an annotated reference. The scvi-tools skill in the bio-research plugin of Anthropic's knowledge-work-plugins repository lists these properties in its label transfer reference, and the model it credits with all three is scANVI.